**Q: If I pull all of my organization's connector requests from the Claude platform API, I assume the oldest ones come back first, like a queue?**

The order is the reverse. List Connector Requests, an endpoint of the beta Connector Requests API on the Claude platform, returns the organization's Connector Requests with the most recently requested first. A Connector Request is the organization's request record for a directory connector that members have asked for. The call is a `GET` on the base path, with no connector ID in it:

```
GET /v1/organizations/connector_requests
```

Expect whatever was requested most recently at the start of the list, with earlier requests following it.